**Updating scvi-tools alone or with its dependencies**

Someone updating an scvi-tools environment can refresh the package by itself or refresh it together with three dependencies: scanpy, anndata and torch. Both routes are documented in `environment_setup.md` for the scvi-tools skill of Anthropic's bio-research plugin, in the knowledge-work-plugins repository. To move all four packages in one step, it runs:

```bash
pip install --upgrade scvi-tools scanpy anndata torch
```

When only the latest scvi-tools release is wanted, the command is shorter:

```bash
pip install --upgrade scvi-tools
```